Raj maintains a quarterly dashboard of his engineering group's Claude Code adoption, fed from Claude Console data. With the move to Claude Enterprise two weeks away, he assumes the old trend lines will simply continue in the new organization.

They won't. Analytics do not migrate from Claude Console to Claude Enterprise, and the Enterprise organization starts with fresh reporting history. Raj should export any Console analytics he needs for historical dashboards before cutover.

His data pull needs a change as well. The Enterprise organization's Analytics/Admin API requires a new API key created in the Enterprise organization, since Console keys don't carry over.

One gap can persist afterward. Traffic that remains on Console API keys, such as CI pipelines, continues to appear only in Console reporting, so Enterprise figures won't include it.